The Idea stage exit criteria in Anthropic's Founder's Playbook are three questions, and a founder is ready to move on only when the answer to all three is yes. Is the problem real and specific? Does the solution address the actual problem? Is there enough signal to justify building? On the second question, the playbook means the problem that the validation process revealed. That is sometimes the same as the problem the founder originally assumed, but not always.